When a law school clinic using Anthropic's `legal-clinic` plugin (Claude for Law School Clinics) needs a case's communication log created or a new client contact added to it, one command does both jobs. The log in question is the per-case `log.md` under `client-comms/`, which tracks phone, email, text, letter and in-person contacts. The command that produces that file and appends to it is `/legal-clinic:client-comms-log`.